Qodo Gen is Qodo's Claude-powered IDE extension, an add-on for the integrated development environment where developers write code. It works during development, automatically generating tests and identifying bugs before the code reaches review, which catches edge cases early. Anthropic's customer story on Qodo put the extension at 40,000 monthly active users. Within Qodo's product line, it comes ahead of Qodo Merge, which handles pull request review.